**Which role is giving this member access?**

*Claude Enterprise: someone has a feature and an admin area I didn't expect. How do I trace the role responsible?*

Open "View effective role" from the "⋮" menu on the member's row in Organization settings > Members. The modal lists the member's assigned custom roles and breaks down their access by tab.

On the Capabilities tab, each capability carries a "Granted by [role name]" label identifying the role that turned it on. The Permissions tab shows each admin permission area with its effective level (No access, Can view, or Can manage) and the role that grants it. The modal is read-only, so make any changes by editing the roles assigned to the member's groups.